Some coding tasks need a command to be executed and not only a file to be changed, for example when a developer wants a project's script run after an edit. A developer talking with Claude in the command line can have that command run straight from the conversation. The feature that makes this possible is terminal access, which is part of Claude Code, Anthropic's terminal-based coding assistant.